**Q: I'm parsing issuer-creation events from the Claude API's compliance activities feed. I coded `jwks_source` as a strict three-value enum. Safe?**

No, leave room for other strings. On the `platform_federation_issuer_created` activity from `GET /v1/compliance/activities`, `jwks_source` describes how the OIDC federation issuer's token-signing keys are obtained. Three values are typical:

- "discovery": the keys come via the issuer's OIDC discovery document.
- "explicit_url": the keys come from a fixed JWKS URL.
- "inline": the keys were supplied directly when the issuer was registered.

When the key source is one that isn't recognized, the activity records it verbatim. A parser that rejects anything outside those three would fail on such an event, so treat the field as a plain string and handle the three known values as common cases.